**Swapping a tool implementation mid-run in Ruby**

Suppose the model has just requested a tool, and your block is handling that message in the Anthropic Ruby SDK's beta tool runner (`client.beta.messages.tool_runner`). If you supply an `Anthropic::BaseTool` with the same name at that moment, the pending call executes the replacement, because the swap takes effect immediately. The full definition is sent, and the tool is callable starting with the request that contains it. The method for this accepts one or more of the values allowed in `tools:`, requires the `inline-tools-2026-09-15` beta, and is named `#add_tools`.